A leveraged buyout model is built for a specific company or deal, and Anthropic's financial-analysis plugin gives Claude a rule for finding out which one. When the user supplies a company name as the argument, the instruction is to use that name. When none is supplied, the instruction is to ask for the target company and deal parameters. This rule belongs to the `/lbo` slash command in the anthropics/financial-services repository, whose argument hint is "[company name or deal details]".